The Learning Commons Knowledge Graph connector is a Claude connector included for all teachers who use Claude for Teachers. It gives Claude access to academic standards across all 50 states and to the progressions beneath those standards. The agent skills in the anthropics/k12-teacher-skills repository are written to make effective use of this connector. The repository's README advises adapting the skills if the environment in which they run does not have access to these tools.